**Map types: loud failure or quiet failure?**

*Reviewing PRs across four codebases that use Claude structured outputs. If someone adds a map field, where do tests catch it?*

That depends on the SDK language. A map, dictionary, or record type lists no keys, and the SDKs react in two ways:

- **Java and Ruby:** the SDK raises an error, so the mistake is visible.
- **Python and TypeScript:** the SDK sends a `dict` or `z.record()` field as an object with empty `properties`. The API accepts the request, and Claude can only fill that field with `{}`.

Watch the Python and TypeScript repos most closely, because a test that only checks for a successful response will pass. In all four languages, either list the keys explicitly or use an array of items with a `key` and a `value`.